**My scheduled task needs some tools installed. Will Claude Code reinstall them every single run, and where do I configure that?**

Use the setup script of the task's cloud environment, which installs dependencies and tools. Its result is cached, so the script doesn't execute again for every session. You choose the environment under **Cloud environment** in the **New scheduled task** dialog, either below **Trigger** or under **Advanced settings > General**; if one is already selected, keep it or switch. Besides the setup script, the environment sets how much internet access each run has and which environment variables Claude can use. Those variables are visible to anyone who uses the environment. Claude Code's cloud scheduled tasks are in research preview.